**Q: In Claude Code's `/plugin`, the Will install section says "Components will be discovered at installation" instead of listing anything. Does that mean the plugin is empty?**

No, the note isn't saying the plugin has nothing in it. When Anthropic has no published component data for a plugin, **Will install** falls back to whatever the marketplace entry declares, or shows one of two notes, depending on where the plugin lives:

- `Components will be discovered at installation`: the plugin is stored inside the marketplace.
- `Component summary not available for remote plugin`: the plugin is fetched from somewhere else.

With either note, the pane hasn't told you which commands, agents, skills, hooks, or servers you'd get, so read the plugin's source files before installing it.